**`FaceDetectionProcessor` with face-api.js**

`FaceDetectionProcessor` is the example in the Zoom plugin's Video SDK Web reference (anthropics/knowledge-work-plugins) that combines face-api.js with `VideoProcessor`, the Zoom Video SDK for Web class for modifying frames before transmission. Its `processFrame` method is async. It draws the frame, awaits `faceapi.detectAllFaces(input)`, outlines each detection's bounding box and returns `true`.

```javascript
// video-processor-worker.js
import * as faceapi from 'face-api.js';

class FaceDetectionProcessor extends VideoProcessor {
  async processFrame(input, output) {
    const ctx = output.getContext('2d');
    ctx.drawImage(input, 0, 0);

    const detections = await faceapi.detectAllFaces(input);

    detections.forEach(detection => {
      const box = detection.box;
      ctx.strokeStyle = '#00ff00';
      ctx.lineWidth = 2;
      ctx.strokeRect(box.x, box.y, box.width, box.height);
    });

    return true;
  }
}
```